Two kinds of workload rewarded delegation when Anthropic measured multimodel Claude setups: jobs bigger than a single context window, and routine jobs whose cost has a long tail. The evidence for oversized jobs came from an internal defect-search benchmark. The routine-work result came from an easy BrowseComp slice and was measured on earlier models. The design that won in those two cases, and only in those, is the orchestrator strategy, where a frontier model plans, dispatches subtasks to cheaper workers, and synthesizes what they return.